**Does Remove Slack Channel return an empty body? I assumed there'd be nothing to log.**

There is a body, and it confirms the removal. A successful Remove Slack Channel request in the Claude Tag API (beta, Claude Enterprise organizations only) returns an object like this:

```json
{
  "type": "slack_channel_deleted",
  "slack_channel_id": "slch_011CZkZmRt4vNq8sHbYw2KdX",
  "id": "slch_011CZkZmRt4vNq8sHbYw2KdX"
}
```

The `type` field is `slack_channel_deleted`. The other two fields, `slack_channel_id` and `id`, both carry the `slch_` ID of the removed channel, so either one tells your log which channel was deleted. Despite the type name, only Claude Tag's data is deleted; the Slack channel and its messages are unchanged.